# Digest pinning for the Claude Enterprise MCP tunnel chart

The Kubernetes deployment of a Claude Enterprise MCP tunnel comes from a chart at `oci://us-docker.pkg.dev/anthropic-public-registry/charts/tunnel`. You verify a specific chart version and digest before deploying, and the deployment tool must then install that same chart. Each tool can lose the pin in its own way.

Helm takes the reference as `tunnel:<chart-version>@<chart-digest>`. The risk lies in automation. If a script passes an empty digest, Helm installs whichever chart the registry serves, so the script has to halt on an empty value.

Argo CD 3.1 and later can pin the digest directly through an `oci://` source:

```yaml
source:
  repoURL: oci://us-docker.pkg.dev/anthropic-public-registry/charts/tunnel
  path: .
  targetRevision: <chart-digest>
```

The `targetRevision` field must hold the digest. A version in that field removes the pin, and Argo CD deploys whichever chart the registry serves.

Argo CD releases before 3.1 use a source with a `chart` field, and such a source accepts only a version. To hold that version steady, copy the verified chart into a registry that you control and that has immutable tags. Then set the exact version in the source.

Verification also covers the container images that the chart references. After rendering the chart to `rendered.yaml` with `helm template`, inspect each `image` entry for a digest that you verified. An image that you built on a verified one for a forward proxy is the exception, because it has your own digest.